**Q: Our faculty senate is debating AI, and I'd like to report Anthropic's position accurately. What has the company actually committed to for universities?**

Anthropic states that it believes AI can fundamentally transform education for the better, with a condition attached: "only if educators and higher education institutions lead the charge." It lists three commitments to responsible AI in higher education. The first is to ensure equitable access, by partnering with institutions to make AI-enhanced education accessible to all students regardless of background. The second is to protect privacy and ensure security. The third is to provide transparency, which Anthropic describes as honestly sharing what Claude can and can't do so that institutions can make informed decisions about how AI fits their educational environment.